Shoppers in a furniture store's room-planning chat often send a snapshot of their living room while a slow delivery estimate is still being worked out. The developer wants the snapshot, the shopper's comment and the finished estimate to reach Claude in one request, and tried sending the snapshot as a separate turn just ahead of the estimate.

The estimate is an async tool call on the Claude Messages API, answered first with a `tool_result` that has `status: "running"`. Its final output is a late result. To send a user's text or image together with a late result, put it after the `tool_result` blocks: the estimate first, then the snapshot and the comment.

The separate turn doesn't help. The API merges consecutive `user` messages, so the snapshot still lands ahead of the result, and the request fails with `` `tool_result` blocks must come before other content ``.